Adaptive thinking works together with tool use in the Messages API, for a single tool call or for several. An agent built this way reasons between tool calls and keeps its reasoning from one turn to the next, provided that thinking blocks are passed back correctly. The blocks are required when returning tool results and must be sent unchanged. A forced tool call skips thinking or returns an error. In Python, appending the whole response content keeps the blocks:

```python
messages.append({"role": "assistant", "content": first.content})
```